**Tagging a traced call with a conversation ID**

*I looked for a conversation ID setter on the client builder in the Anthropic Java SDK so my OpenTelemetry traces show which thread a request belongs to. Am I looking in the wrong place?*

Look at the call instead. The conversation ID for tracing goes into the request options of a single call, passed as the second argument to `client.messages().create(...)`. Build an `OpenTelemetryRequestOptions` with `conversationId(...)` and nest it inside `RequestOptions`:

```java
var message = client.messages().create(params, RequestOptions.builder()
    .openTelemetry(OpenTelemetryRequestOptions.builder().conversationId("conv_42").build())
    .build());
```

In this example `params` holds the message request and `"conv_42"` is the ID. Because the options belong to that one call, pass the ID again on each call of the conversation that should carry it.